Idle and terminated are two of the states in the session lifecycle of Claude Managed Agents. Each has its own defined semantics, and a session changes status through status transitions. The lifecycle also comes with resume rules, which govern resuming a session. These concepts apply to sessions, while agents have a different lifecycle made of create, update, list-versions and archive.